Every time a museum's audio-guide text came back breaking a style rule, Henrik added another capitalized warning to his prompt. The prompt he sends through the Claude API kept growing, and some rules still slipped through.

Instead of fighting with one massive prompt, Henrik can use a two-step chaining workflow, where chaining means handling a task as a sequence of focused requests. In step 1, he sends the initial prompt and accepts that the result might not be perfect: Claude writes the text, possibly violating some constraints. In step 2, he makes a follow-up request devoted to fixing the problems. That request includes the text Claude just wrote, together with targeted revision instructions, such as removing every emoji and replacing overly casual phrases with professional wording.